Turn 40 of a Claude Code session also re-reads the 39 turns ahead of it, which makes a single long session pricier than several short ones covering identical work. Lydia Hallie's "Maximizing the value of your Claude Code sessions" draws the practical rules from this. Once an earlier stage of the current task is finished, run `/compact` and say what it should keep; if the answer is always the same, put it under "Compact instructions" in `CLAUDE.md`. For a different task, first use `/rename` if the session may be needed again, then start over with `/clear`.